An integration test for a Go weather-briefing service points the client at a fake server that always answers 503. The developer expects one hit per `client.Messages.New()` call and counts three.

This is the default behavior of the Anthropic Go SDK, which retries certain errors up to two times, making three attempts in all. For most methods, including `client.Messages.New()`, the retried failures are connection errors, timeouts, 408 Request Timeout, 409 Conflict, 429 Too Many Requests and 5xx server errors.

Some create methods, such as `client.Beta.Agents.New()`, are retried in fewer cases to avoid duplicate resources: only on a 429 response, or when the SDK couldn't connect and so never sent the request. For a test that needs a single attempt, the developer can build the client with `option.WithMaxRetries(0)`.